What does the weekly growth brief look like for a café owner like Jun, who prefers something to glance at over paragraphs? The default output of the marketing-monday skill in Anthropic's Small Business plugin is a visual artifact: the brief rendered as a one-page HTML document in the house style. The page mirrors the merged brief. Growth stat tiles carry the headline numbers, and a sentiment-themes panel shows what customers said with verbatim quotes. A competitor-changes list is dated and labeled observed vs. inferred, so Jun can tell what was seen from what was deduced. A three-actions panel comes last. The chat summary stays as well, since the skill treats the artifact as additive and never the only copy.